**Picking a Claude model for a new project. What do the current ones cost, and which have the freshest knowledge?**

Here are base prices per million tokens, alongside each model's reliable knowledge cutoff, the date through which its knowledge is most extensive and reliable:

| Model | Input / output | Reliable cutoff |
| :-- | :-- | :-- |
| Claude Fable 5.2 | $8 / $40 | Jun 2026 |
| Claude Opus 5.6 | $4 / $20 | Oct 2026 |
| Claude Sonnet 5.6 | $2 / $10 | Oct 2026 |
| Claude Haiku 5.5 | From $0.10 / $0.50 | Jun 2026 |

Claude Opus 5.6 and Claude Sonnet 5.6 have the latest cutoff. Price doesn't track recency: Claude Fable 5.2 costs the most yet shares its June 2026 cutoff with Claude Haiku 5.5, whose figures are starting prices.